**Briefing: Layout Rules for the S&P Global Corp Dev Tear Sheet**

**Subject.** The tear-sheet skill in the S&P Global plugin (anthropics/financial-services repository) generates company profiles as Word documents. Its Corporate Development (Corp Dev) template, written for teams evaluating an acquisition target, sets the following rules for what the rendered page looks like.

**The centerpiece.** Strategic Fit Analysis, which maps how the target overlaps with or complements the acquirer, should look like the most important content on the page. Its text is raised to 9.5pt (size: 19), slightly larger than standard body text. Its bullets use the standard indented block style from the skill's global style config, with a 360 DXA left indent. Left-border accents are forbidden, because they render inconsistently in docx-js.

**The length.** Two pages is the target. The profile may use both in full if the content is substantive. A third page is allowed only when the user explicitly asks for a longer format.

**The check before rendering.** Claude is instructed to estimate page count mentally before producing the document. The template warns that 3 long Strategic Fit bullets plus the 4 bullets of Integration Considerations can take up a full page by themselves. In that case the Strategic Fit bullets are the first to be compressed, even though that analysis is the centerpiece.

**A table that must not appear.** The template bars a Management Team table. No S&P Global tool returns executive data, a point covered by the skill's Data Integrity Rule 10, and management names taken from training data will be stale.